A hobbyist building a chat helper for her book club sends Zoom a token request and gets back error 4705. She copied part of the request from a tutorial for another service. According to the zoom-oauth skill in the partner-built Zoom plugin, 4705 means "Grant type not supported." The grant type is the `grant_type` value that says which authorization flow a request uses, and the skill names four valid ones: `account_credentials`, `authorization_code`, `urn:ietf:params:oauth:grant-type:device_code` and `client_credentials`. She needs to replace the copied value with one of these. For chatbot message operations, the skill's request is:

```bash
POST https://zoom.us/oauth/token?grant_type=client_credentials

Headers:
Authorization: Basic {Base64(ClientID:ClientSecret)}
```